`prefix_mismatch_behavior: "drop_block"` lets the Claude API drop thinking from turns that are reinserted after compaction at a token threshold, a beta feature that summarizes older turns once input tokens reach a trigger. On Claude models with preserved thinking, those reinserted turns do not keep their thinking. The alternative to this setting is to strip the thinking from the turns yourself before reinserting them.